`model` is the field in a Claude token counting request that selects the tokenizer, the component that splits input into tokens. Because the count follows that field, set it to the ID of the model that will serve the real request. With the Anthropic Python SDK, for a prompt bound for Claude Fable 5.2:

```python
import anthropic

client = anthropic.Anthropic()

response = client.messages.count_tokens(
    model="claude-fable-5-2",
    messages=[{"role": "user", "content": "Draft a product update email."}],
)
print(response.json())
```

The returned `input_tokens` value is an estimate under Claude Fable 5.2's tokenizer.